**Java SDK: I'm looking for `evaluated_permission` on a bash tool call event and can't find that name. Does it only exist for MCP calls?**

It exists on both, but Java spells it `evaluatedPermission`. In Claude Managed Agents (beta), two events carry the field: `agent.tool_use`, a call to a prebuilt agent tool such as bash or file operations, and `agent.mcp_tool_use`, a call to an MCP server tool.

| Language | Name for `evaluated_permission` |
| --- | --- |
| Java, PHP | `evaluatedPermission` |
| C#, Go | `EvaluatedPermission` |

Both events usually carry `evaluation` too (`Evaluation` in C# and Go), so allow for it to be missing. These fields show how the call was evaluated. The outcome of running the tool comes separately, as `agent.tool_result` for prebuilt tools and `agent.mcp_tool_result` for MCP tools.